**Q: Java shop here. When the `claude-api` skill activates, does Claude read the Python and Ruby docs as well?**

It reads only what your work calls for. The `claude-api` skill uses progressive disclosure, meaning Claude loads documentation selectively instead of all at once. Three things decide the selection: the project's language, the surface, and the task at hand. A Java project sending batches through the Messages API gets the docs relevant to that combination, which keeps context usage efficient.

The full skill is much broader. It holds detailed, current reference material for two surfaces, the Messages API and Claude Managed Agents (beta), and covers both in eight languages: Python, TypeScript, C#, Go, Java, PHP, Ruby, and cURL.